One extra notch of effort is all that an unlucky low score costs a team searching for a cheaper Claude model tier and effort level, because a miss simply moves the search to the next effort setting on that tier. An unlucky high score does more damage. Even so, a miss that falls within run-to-run noise of the required eval score is run again before effort goes up. The model × effort cost walk names this milder error a false fail.